**The `tool_result` block**

A `tool_result` block returns the output of a client-side tool (one run by the developer's code) to Claude. The Claude Cookbook customer service agent recipe (April 3, 2024, Python, Claude API) places it in a user-role message, after the original user message and Claude's response. `tool_use_id` is the `id` of the `tool_use` block in which Claude requested the tool, and the output is converted with `str()`.

```python
messages = [
    {"role": "user", "content": user_message},
    {"role": "assistant", "content": response.content},
    {
        "role": "user",
        "content": [
            {
                "type": "tool_result",
                "tool_use_id": tool_use.id,
                "content": str(tool_result),
            }
        ],
    },
]
```